**Q: When writing a rubric for Managed Agents Outcomes, should I err toward strict or lenient?**

Err toward strict. In Outcomes, part of the Claude Managed Agents beta, a grader agent checks each draft against your rubric and the writer agent revises until the draft passes or the loop reaches the cap you set. The two mistakes have unequal costs. A grader that is too strict costs you an extra loop, while one that is too lenient ends the loop with the bad version still in place. So make the grader earn its "satisfied" verdict: require concrete evidence before it passes anything, such as a fetched page, a traced formula, or a file:line reference.